**Where does my spawn script get the per-session secret? I don't see it among the variables that the `ant` poller sets.**

It arrives on standard input. When `ant beta:worker poll --on-work` calls your script for a self-hosted Claude Managed Agents (beta) session, it passes the claimed work item as JSON. The item can carry a `secret` field that Anthropic issues for that session. Read it and export it:

```bash
ANTHROPIC_WORK_SECRET="$(jq -r '.secret // empty')"
export ANTHROPIC_WORK_SECRET
```

Because these lines run in the script, `jq` must be installed on the poller host. The script can then hand the value to that session's sandbox with `-e ANTHROPIC_WORK_SECRET` on `docker run`.